**Where does `Model 'claude-opus-9' not found` come from? Is Claude Code comparing against a built-in list or asking the server?**

Both can be involved, but this message is usually the server's reply. It means you switched to a model by name and Claude Code couldn't confirm that a model with that name exists.

Claude Code accepts model aliases and certain other spellings locally. For any name outside those, it sends a minimal API request to verify the model, and the "not found" error is typically what your API endpoint answered. Running `/model` with no argument shows the models available to your account, so you can pick one of those.